**What `content` and `meta` become in a Claude Code channel event**

`content` and `meta` are the two params of the `notifications/claude/channel` notification, which a channel (an MCP server that pushes events into Claude Code, in research preview) emits. Claude Code places the `content` string in the body of a `<channel>` tag. Each entry of `meta` turns into one attribute on that same tag. The attributes hold routing context, for example a chat ID, a sender name or an alert severity. With `meta: { severity: 'high' }`, Claude receives:

```text
<channel source="your-channel" severity="high">
build failed on main: https://ci.example.com/run/1234
</channel>
```